Each line of a proposal's price should correspond to something the customer sees as a decision to make. Where the owner offers a choice, the alternatives appear as tiers with clear labels, and the proposal states which one is recommended. These pricing rules belong to the proposal-builder skill in Anthropic's Small Business plugin, which puts them in the sixth part of its fallback structure, headed "Investment".